Suppose a service holds a short-lived JSON Web Token that carries its SPIFFE ID. That token is a JWT-SVID, or SPIFFE Verifiable Identity Document in JWT form. For teams using Secrets Manager from Idira, the vendor once called CyberArk, both the ID and the token come from its SPIFFE implementation, Secure Workload Access (SWA). A service identified this way can be federated to the Claude API with Workload Identity Federation.